`BetaClaudeCodeManagedSettingsMode` is a type in the beta Claude API that represents an organization's Claude Code managed settings mode. It is defined as a choice between two other types, `BetaClaudeCodeManagedSettingsOrganizationMode` and `BetaClaudeCodeManagedSettingsRBACGroupsMode`, so a value of this type takes one of those two forms. The API reference writes the definition as follows:

```
BetaClaudeCodeManagedSettingsMode = BetaClaudeCodeManagedSettingsOrganizationMode or BetaClaudeCodeManagedSettingsRBACGroupsMode
```